**I'm mapping integrations for our team. Which exact tools does the Orion plugin for Claude list for the portfolio accounting side?**

Orion Connect, Orion's portfolio accounting solution, has nine tools in the plugin, each beginning with `orion_connect_`:

```
orion_connect_list_reports
orion_connect_get_report_parameters
orion_connect_generate_report_rb3
orion_connect_search_households
orion_connect_search_accounts
orion_connect_list_household_accounts
orion_connect_get_household_address
orion_connect_get_current_value
orion_connect_lookup_account_owner
```

Going by their names, three concern reports: listing them, getting their parameters and generating one. Two are searches, one for households and one for accounts. The remaining four are named for a household's accounts, a household's address, a current value and an account's owner. The plugin has a separate group of tools for Redtail, Orion's CRM.